**Two system blocks never change in my Claude Messages API requests: short instructions, then a long product manual. I assumed `cache_control` marks where caching starts, so it goes on the first one. Correct?**

It belongs at the other end. For prompt caching, `cache_control` goes on the last block of the stable prefix. The stable prefix is the opening part of the prompt that stays the same from one request to the next. Yours is the instructions plus the manual, so the manual is the block to mark. The user's question changes per call and comes after the prefix.

```json
{
  "model": "claude-opus-5-6",
  "max_tokens": 16000,
  "system": [
    {"type": "text", "text": "<instructions...>"},
    {"type": "text", "text": "<product manual...>", "cache_control": {"type": "ephemeral"}}
  ],
  "messages": [{"role": "user", "content": "How do I reset the device?"}]
}
```